**Do plugins from user-added marketplaces in Claude Desktop update on their own, and can I stop it?**

They can, and you have two ways to stop it. Claude Desktop v20.12914.0 (2026-12-31) added "Sync automatically" for plugin marketplaces that users of third-party (3P) deployments add in the Claude tab. It is on by default for new marketplaces. While it is on, plugins that the user hasn't changed update about daily, and an update brings along any new hooks and programs.

The `disableNonessentialTelemetry` setting keeps "Sync automatically" off. So does `disableAutoUpdates`, but that setting also stops updates of the app itself, so choose it only if you want both effects.